# Decision guide: does your Claude plugin need an MCP connector?

A Claude plugin can carry any mix of skills, MCP connectors, commands, and agents in one folder that people add together. A first plugin can be a skill alone or a skill paired with a connector to your product's remote MCP server.

**Choose a skill alone when there is no server to call.** Create `skills/<skill-name>/SKILL.md`, give it `name` and `description` frontmatter between `---` lines, and write instructions that tell Claude when and how to do the task. Skip `.mcp.json`, and keep connector tool calls out of the instructions.

**Add a connector when your product has a remote MCP server.** Create `.mcp.json` at the plugin root and reference the server by URL, replacing this placeholder address with your own:

```json
{
  "mcpServers": {
    "expenses": {
      "type": "http",
      "url": "https://mcp.example.com/mcp"
    }
  }
}
```

The skill can now call the connector's tools. An expense skill might instruct Claude to call the expenses connector's `create_report` tool with the amount, date, merchant, and currency from a receipt.

Choosing a connector brings two things to plan for:

- **Credentials stay out of the file.** The plugin's files reach every person who installs it, so `.mcp.json` must never hold an API key or another secret.
- **Users take a sign-in step.** On claude.ai and in Cowork, the server is listed on the plugin's **Connectors** tab, where a user adds or connects it and completes your server's OAuth flow. Team and Enterprise plans add a step before that: an Owner adds the connector for the organization, after which members connect using their own accounts.